**Is lowering effort on Claude a harmless way to save?**

*I've always treated effort and budgets as pure cost settings, separate from the riskier business of swapping models.*

They belong in the same group as swapping models. The Claude API has four tradeoff levers, meaning changes that exchange cost for intelligence: budgets, effort, model choice and multi-model architectures. Every one of the four changes what the model can do, so none is a billing-only adjustment. Lower the effort or tighten a budget too far and you lose quality. The levers that carry no such cost are a different set, called free wins: prompt caching, input-token hygiene, loop hygiene, output-token hygiene and batch processing.